The release workflow of the Claude Agent SDK for Python (`.github/workflows/publish.yml`) tracks two version numbers separately: the version of the package and the version of the Claude Code CLI bundled in it. Because the two are kept apart, maintainers can release a new package version that carries an updated CLI without making code changes.